Claude Code was the product Bristol Myers Squibb (BMS) rolled out first, to its global developers and data scientists, according to Anthropic's customer case study on the company. The case study put that group at more than 3,000 people. With Claude Code, they no longer had to build and maintain their own orchestration and agent infrastructure, and they could focus on building new products instead.